At a strategy offsite for a drug developer, the leadership team spends an hour debating whether AI will matter to their industry at all. The company's strategy director wants to know how others frame that debate. Anthropic's Enterprise AI Transformation Guide for Life Sciences takes the position that the debate is aimed at the wrong question. In its closing vision it says: "The question isn't whether AI will reshape life sciences. It's whether your organization will lead that change or follow competitors who moved first." Anthropic's contention treats the reshaping of life sciences by AI as settled and puts the open choice on timing, between leading and following rivals who acted earlier. The director can bring that framing back to the group, identified as Anthropic's view, and shift the discussion toward where the company intends to stand.